`webEventConsumer.event` is the generic way to register an event listener in Zoom Rivet. It takes an event name and a handler:

```ts
webEventConsumer.event("event_name", handler)
```

Rivet also has shortcuts, which can be used where they are available: `onSlashCommand`, `onButtonClick` and `onChannelMessagePosted` are the ones named by the rivet-sdk skill in the partner-built Zoom plugin. Registering listeners is step four of the Rivet lifecycle in that skill.